**Q: Is there a grace period after the retention limit goes back on? Idle cleanup has been off for three weeks since we rolled back self-hosted Claude Managed Agents, and plenty of sessions haven't been touched in that time.**

There is none. Idle cleanup deletes a session's `/workspace` files once the session has been idle for your limit, and the days with cleanup off count as idle time. With a 7-day limit, a session untouched for those three weeks is already past it and can lose its files within minutes of your applying the limit. Copy everything that you want to keep before you change the setting. Also confirm that you no longer run 0.17.x or earlier and, after a database restore, that your usual idle limit has passed since the restore.